# Reference Sheet: Tools of the Mapbox Connector

**Product:** Mapbox connector, which connects Claude to Mapbox's location infrastructure.
**Marketplace address:** claude.com/marketplace/plugins/mapbox-mcp
**Tagline:** "Location infrastructure for AI. Build maps, dashboards, and apps with live location data."

The Claude marketplace listing for the connector names its tools in alphabetical order, and every name ends in `_tool`. They include the following.

| First letter | Tool names |
|---|---|
| A | `area_tool` |
| B | `bbox_tool`, `bearing_tool`, `buffer_tool` |
| C | `category_list_tool`, `category_search_tool`, `centroid_tool`, `convex_tool` |
| D | `destination_tool`, `difference_tool`, `directions_tool`, `distance_tool` |
| E | `elevation_tool` |
| F | `feedback_tool` |
| G | `ground_location_tool` |
| I | `intersect_tool`, `isochrone_tool` |
| L | `length_tool`, `list_public_tokens_tool` |
| M | `map_matching_tool`, `matrix_tool`, `midpoint_tool` |
| N | `nearest_point_on_line_tool`, `nearest_point_tool` |

Several names are easy to confuse. Two begin with `category_`, one ending in `list_tool` and the other in `search_tool`. Two begin with `nearest_point_`, and only one of them contains `on_line`. The four names starting with D are `destination_tool`, `difference_tool`, `directions_tool` and `distance_tool`.

**Where the answers come from.** The listing claims that with the connector, addresses, places, coordinates and distances are taken from live Mapbox data instead of the model's memory. It gives this point the heading "Location answers you can trust."